**Q: I run Claude Code with `ENABLE_TOOL_SEARCH=auto`. After resuming a session, `/context` shows my MCP tools as `(deferred)`, but they add up to well under 10% of the context window. Is this a bug?**

No. In `auto` mode, Claude Code loads MCP tools upfront while their definitions total under 10% of the context window, and turns on tool search (loading tools on demand) at 10% or more. If `/context` shows `(deferred)` or `(loaded on-demand)` while you're below the threshold, tool search was already on in that conversation and stayed on. The total can fall afterward, for example while MCP servers reconnect after you resume a session. You don't have to change anything, because Claude loads each of those tools when a task calls for it.